**Q: What do I actually get back from escalation-flagger? Just a note saying to take it upstairs?**

You get something more specific than that. The escalation-flagger skill in Anthropic's commercial-legal plugin (anthropics/claude-for-legal) tells Claude to name a particular person or role as the approver, and it rules out vague answers such as "legal leadership."

It also has Claude draft the ask, the message to that approver. The draft covers four things: what the contract says, what your team's playbook says, the options along with a recommendation, and the date by which a decision is needed. The skill tells Claude to show that draft and leave the sending to the lawyer.